Anthropic's pptx skill, the PowerPoint instructions for Claude kept in the anthropics/skills repository, ties a deck's structure to two things: its size and its purpose. On size, it notes that a short deck might not need an introduction and a conclusion, and that a long deck might need dividers between topics. On purpose, it says to build toward what the deck is for, and lists five aims: a decision, consensus, a celebration, resolving a disagreement, or opening a discussion.